**Case study: one request, two organizations, two outcomes**

Priya consults for two companies, and each has its own organization on the Claude API. She turns on experimental features through the `anthropic-beta` request header, which carries the names of the betas that a request opts into. A script that she wrote for the first company ran without trouble. Under the second company's API key, the identical script came back with HTTP `400` and an error of type `invalid_request_error`.

Her first guess was a typo introduced while copying. The Claude API makes that easy to check, because its message repeats the rejected value between backticks. For a value of `invalid-beta-name`, the wording is:

```text
Unexpected value(s) `invalid-beta-name` for the `anthropic-beta` header. Please consult our documentation at platform.claude.com/docs or try again without the header.
```

In Priya's response, the string between the first pair of backticks matched the documented beta name character for character. Nothing had been mistyped.

That left the other explanation. The "Unexpected value(s)" message covers two situations: the beta name is invalid, or the beta is real and the calling organization has no access to it. Both produce the same status code and the same error type, so the response alone did not tell her which one applied. The comparison did. A correctly spelled name that one organization could use and the other could not pointed to access.

The second company's service was already live, which made this a production issue. Help with production issues on the Claude API comes from support at https://support.claude.com/, and Priya wrote there. She described the two outcomes and pasted in the quoted beta name along with the `request_id` from the JSON body of the failed response.